**Can I build an "uploads per day" metric by counting the file frames my Inference hooks server receives?**

The number would be wrong, because frames aren't files. One file can reach your AI security server several times in separate frames, each with its own `request_id` and its own verdict. A document that a member attaches in a chat or a project can produce two frames, and nothing links them. Uploading the same file again creates another new frame.

This also shapes verdict logic. Base each decision only on what the frame holds, so the same file gets the same answer every time it appears. A rule that depends on how many frames you've already seen could allow one and deny the next. File checks are in beta, and Inference hooks require a Claude Enterprise organization.